To modify a Workspace that already exists in an organization, a Claude API caller puts the Workspace's ID in the URL path, sends a POST request, and gets a `Workspace` object back. The ID is a string and fills the `workspace_id` slot in `/v1/organizations/workspaces/{workspace_id}`. An `anthropic-version` header can accompany the call but isn't mandatory. This operation is named Update Workspace.